Diego, a backend developer, wants every test run, build and script that Claude executes for him in Claude Code to pass through a small wrapper of his own. So far he has been asking Claude in each prompt to put the wrapper's name in front of its commands.

The environment variable `CLAUDE_CODE_SHELL_PREFIX` is made for this. It wraps the shell commands Claude runs on the user's behalf, such as Bash tool calls, hooks, and the commands that start stdio MCP servers. Each command reaches Diego's wrapper as a single shell-quoted string in `$1`, which the wrapper re-evaluates.

He shouldn't reach for the similar-sounding `CLAUDE_CODE_PROCESS_WRAPPER`. That variable wraps Claude Code's own processes, such as the background service and agent view sessions, and a script written for one of the two variables doesn't work as the other.